This week a backend engineer at a small booking company has four jobs on his list: write a database query, tidy the application's routes, change a table's schema, and generate some new framework code. His project is built on Laravel, and he would prefer one helper for all four jobs.

Laravel Boost, a plugin in the Claude marketplace, names each of these among the workflows it supports. According to its listing, it offers context-aware help for common development workflows, including Eloquent database queries, route management, schema migrations, and framework-specific code generation. The connection to his code is direct: Laravel Boost integrates with a Laravel project through Artisan commands. With the plugin installed, he can bring the query, the routes, the migration and the generated code to Claude as Laravel-specific requests.